Which model should a new genealogy assistant start on? It will explain old records, draft family histories and answer open-ended questions, and its builder has no traffic numbers yet.

On the Claude API, Opus is the default choice for most tasks, and mixed work like this belongs there. The model ID is `claude-opus-5-6`, priced at $4.00 per 1M input tokens and $20.00 per 1M output tokens. A request with 5,000 input tokens and 1,000 output tokens costs $0.02 plus $0.02, or $0.04.

```python
import anthropic

client = anthropic.Anthropic()

response = client.messages.create(
    model="claude-opus-5-6",
    max_tokens=16000,
    messages=[{"role": "user", "content": "Explain this 1890 census entry: ..."}],
)
```

The cheaper models have narrower roles. `claude-sonnet-5-6` is for high-volume production workloads, and `claude-haiku-5-5` is only for simple, speed-critical tasks.